**Q: On-Call Kit, INC-2031 fixture: what steps does the responder take?**

In this fictional thread from the anthropics/oncall-kit repository, the made-up responder Priya Shah investigates a CI incident in this order:

1. She scopes the problem by comparing the failure rate by pipeline over 6 hours against the previous day:

```
sum(ci.test.failures) by (pipeline)
```

2. She checks the timeline against the releases feed and merges to `ci/` paths in the last 2 hours.
3. She pulls one full failure log from the log store and reads it instead of relying on the summary.
4. She states the root cause, a skip-filter over-match after a refactor, and the fix, reverting the filter.
5. She resolves the incident once metrics are back to baseline.